Claude Opus 5.6, Opus 5.5, Opus 5, Opus 4.8, Opus 4.7 and Opus 4.6 all support data residency, the Claude Platform controls that include `inference_geo` for choosing where inference runs. Through the Messages API, these six models support it on the Claude API, Claude Platform on AWS and Claude Models on Google Cloud (Anthropic managed). Through Claude Managed Agents, they support it on the Claude API and Claude Platform on AWS, with no Managed Agents listing for the Google Cloud platform.